A part-time trader checks her positions between shifts at a clinic. Last month's totals are little help to her. She wants to know what her tokens are worth now, what her wallet holds and whether she is up or down.

The Allium connector for Claude lists real-time APIs, the interfaces that supply current data, alongside its query features. By the account of its marketplace listing, these APIs cover four things: token prices, wallet balances, holdings P&L (profit and loss), and Hyperliquid markets. Her three questions map onto the first three. After adding Allium to Claude, she can phrase the request the way the listing does: "Show this wallet's holdings and P&L." Hyperliquid markets, the fourth item, are covered by the real-time APIs as well.